**Scoring a summary with nothing to compare it to**

Summaries, explanations and drafted emails from a Claude-powered app have no single right answer, although their quality criteria can be stated clearly. Sometimes there is also no baseline, or the team wants an absolute number for each case instead of a win rate. An eval can then send the input, the one output and the written criteria to another Claude call, which replies with a score and a brief explanation. That grader is the model-graded pointwise rubric.